The algorithmic-art skill, one of the skills in Anthropic's anthropics/skills GitHub repository, explains seed variations through a printmaking comparison: it is "like creating a series of prints from the same plate." The algorithm behind the artwork stays consistent, while each seed, the number feeding its seeded randomness, reveals different facets of the algorithm's potential. Because the artifact is interactive, users discover their own favorites by exploring the seed space.